**Q: We'd rather not ship a shared secret with our Node service. Does the MCP TypeScript SDK support signing with our own key, or is that a custom job?**

It's built in. `PrivateKeyJwtProvider` from `@modelcontextprotocol/client` authenticates an MCP client with a JWT private key:

```typescript
import { PrivateKeyJwtProvider } from "@modelcontextprotocol/client";

const provider = new PrivateKeyJwtProvider({
  clientId: "my-service",
  privateKey: process.env.CLIENT_PRIVATE_KEY_PEM,
  algorithm: "RS256",
  expectedIssuer: "https://auth.example.com",
});
```

The client signs a JWT assertion with the key, and the authorization server checks the signature against your registered public key, so the signing key never travels. `expectedIssuer` makes the client refuse any authorization server other than the one that provisioned the credentials. Hand the provider to `StreamableHTTPClientTransport` as `authProvider` to connect.